The financial analysis plugin is the core of the open-source financial services plugin set for Cowork, which also works in Claude Code. It builds comparable company analyses, DCF (discounted cash flow) models, LBO (leveraged buyout) models, and 3-statement financials. All shared MCP (Model Context Protocol) connectors for financial data providers come with it, though a provider may require a separate subscription or API key. Install it first, because the other plugins use its shared tools and data connectors. A qualified professional should always review its output before decision-making.